Ben maintains developer tooling at a small startup. After his admin connected Datadog to Claude Tag, he started wondering how the keys reach Claude's requests, and whether he ought to paste them into a thread so that Claude can authenticate its queries.

Pasting isn't needed. With the Claude Tag Datadog connector, a component called the Agent Proxy injects the Datadog credential at the network boundary, outside the sandbox.

The keys go in one place: the connect form under **Organization settings > Claude Tag > Claude's connectors**, in the fields **Claude's API key** and **Claude's application key**. Both come from a Datadog service account, so Claude connects with its own credential, not Ben's. In a channel where the connector is on, Ben just asks Claude to look at the metrics, logs, or monitors that he needs.